# Decision guide: skill or subagent in Claude Code

Skills and subagents both shape how Claude Code handles a task, but they treat context differently. Context here means the material Claude is working with in a conversation.

A **skill** adds knowledge to the conversation already in progress. When it activates, its instructions join the existing context.

A **subagent** works somewhere else. It runs in a separate context, isolated from the main conversation, where it takes a task, carries it out independently, and hands back results.

## Questions to ask

**Should the task be handed off to a separate execution context?** If so, use a subagent, because delegation is its purpose.

**Does the work need different tool access than the main conversation has?** That need points to a subagent.

**Should the delegated work be kept apart from the main context?** Isolation of that kind also calls for a subagent.

**Is the goal to improve what Claude knows for the task at hand?** Then a skill fits, since it enhances Claude's knowledge in the conversation where the work is happening.

**Does the expertise apply throughout the conversation?** A skill is again the right choice.

## Two contrasting cases

A developer is building a feature with Claude and wants specialized guidance to inform the work from the first message to the last. The expertise has to sit in the shared context, so this is a skill.

The same developer later wants an investigation done on the side and cares only about the findings. The task can be delegated and worked on independently, so this is a subagent, which returns its results to the main conversation.